Responsibility for content and traffic on a Claude Enterprise MCP tunnel rests with the organization, and it covers everything that transits the tunnel. Three of the organization's duties concern the servers and the network:

- Require OAuth on each MCP server.
- Limit each MCP server to the tools that its purpose requires.
- Restrict network access to the proxy and to the MCP servers.